Synthesis is the last step of the example deal valuation workflow for Claude's Databricks integration. By that point Claude has results from Genie (natural language to SQL queries), from the organization's custom Unity Catalog functions, and from AI Search (semantic search over indexed documents). Claude might combine them into a valuation range, a recommended capital structure and a set of relevant precedents. Ideally, its reply is a report that states the valuation range and a recommended offer price and cites the sources that led to the recommendation.